**Hook type fields added in Python Claude Agent SDK 0.1.29**

`PreToolUseHookInput`, `PostToolUseHookInput`, `SubagentStopHookInput`, `PreToolUseHookSpecificOutput` and `PostToolUseHookSpecificOutput` are existing hook input and output types that received missing fields in version 0.1.29 of the Python Claude Agent SDK. The additions were:

- `PreToolUseHookInput` gained `tool_use_id`.
- `PostToolUseHookInput` gained `tool_use_id`.
- `SubagentStopHookInput` gained `agent_id`, `agent_transcript_path` and `agent_type`.
- `PreToolUseHookSpecificOutput` gained `additionalContext`.
- `PostToolUseHookSpecificOutput` gained `updatedMCPToolOutput`.